Editing the messages of the beta Claude SDK tool runner on every pass can leave the loop unable to exit, since the exit on a message without tool calls applies when history was left unmodified. Change state only under a condition. In any iteration where you do change it, the assistant message and tool results aren't appended, and supplying them is your job if you want the turn kept. For an upper bound, Go uses `MaxIterations`, Java `.maxIterations()`, PHP and C# `maxIterations`, and Python and TypeScript `max_iterations`.